When a subagent called as a tool returns nothing at all, the v1 variant of the support-desk example in anthropics/single-agent-loop-kit counts that as an error. A result that has content but fails to match `app/subagent_response.schema.json` is handled more leniently: it moves on with a low-confidence mark and a caveat attached. Both behaviours belong to `run_subagent_as_tool`, defined in `app/subagents.py`.